# Forum answer: "My Rust Bedrock client ignores my AWS credentials"

**Question.** My default AWS credentials are set up on this machine. I'm using the `anthropic` Rust crate to reach Claude Opus 5.6 on Amazon Bedrock, and I began with `Client::builder()` from `anthropic::platforms::bedrock_mantle`. What am I missing?

**Answer.** Two separate things need to change: the constructor and the module.

First, the constructor. On a cloud platform client, `Client::builder()` performs no credential lookup at all. The functions that find the default AWS credentials (or Google credentials, for a Google platform client) are the platform's `Client::from_env()` and `ClientBuilder::from_env()`. With the Cargo feature enabled, a `bedrock_mantle` client that finds those credentials and sets a region looks like this:

```bash
cargo add anthropic --features bedrock
```

```rust
let client = anthropic::platforms::bedrock_mantle::ClientBuilder::from_env()
    .region("us-east-1")
    .build()?;
```

Second, the module. That snippet solves the credential problem, but it is the wrong client for your model. Some models are offered on `bedrock-runtime` only, and Claude Opus 5.6 is one of them. Those models need the `bedrock` module in `anthropic::platforms`, not `bedrock_mantle`.

For your project, then, switch the import to `anthropic::platforms::bedrock` and start from its `Client::from_env()` or `ClientBuilder::from_env()`. Keep the `bedrock_mantle` snippet for models that aren't limited to `bedrock-runtime`. The Rust SDK is in beta, and a minor release such as 0.1 to 0.2 can change these interfaces.